# Questions and answers: connections, sharing and consent in the Compliance API

Each name below is a value for the `activity_types[]` filter of `GET /v1/compliance/activities`, the Compliance API endpoint that lists an organization's activities.

**How can I see when Slack was connected for Claude in Slack?**
Filter on `slack_workspace_claimed`. It records a Slack workspace or an Enterprise Grid organization being connected to your organization. A disconnection is `slack_workspace_claim_revoked`.

**Does the feed show that a shared session was opened?**
Yes. `session_share_accessed` records access to a session share, alongside `session_share_created` and `session_share_revoked` for the start and end of the share.

**Which type covers plugin settings chosen by an admin?**
`plugin_installation_preference_updated` appears when an org admin changes the installation preference for a plugin.

**What does `user_consent_recorded` mean?**
A user granted a consent for a specific entity. One such case is consumer health consent for an MCP server. If the user later withdraws a consent they had granted, the feed shows `user_consent_revoked`.

**Where do MCP tunnels appear?**
Creating and archiving a tunnel are `tunnel_created` and `tunnel_archived`. Adding an inner-TLS CA certificate is `tunnel_certificate_added`, and revoking one is `tunnel_certificate_revoked`. Access tokens for MCP tunnels are logged as `tunnel_token_minted` when created and `tunnel_token_revoked` when revoked. `tunnel_token_revealed` reports that the tunnel's Cloudflare connector secret was revealed to the caller.

**Can several types go in one request?**
The filter takes an array:

```http
GET /v1/compliance/activities?activity_types[]=slack_workspace_claimed&activity_types[]=slack_workspace_claim_revoked
```

It cannot be combined with `exclude_activity_types[]`.